**Q: My company keeps its travel and expense data in Navan. Is there any way to get at that from Claude?**

Yes. Navan has a plugin listed in the Claude marketplace, at claude.com/marketplace/plugins/navan. The listing sums up its purpose in one line: "Access and analyze your Navan financial and travel data". An "Add to Claude" link on that page opens in a new tab.

The plugin covers both kinds of data you mention. On the financial side, the listing names transactions, reimbursements, cards, receipts and policies as things to query and analyze. On the travel side, it names bookings and says users can book and manage travel. All of this is described as happening via Claude.